An event-ticketing company restored Sunday's backup and froze its refund agents again. Browsing the server afterward, a developer spots a test session that he deleted on Monday and sessions that he had since closed out. He thought freezing the agents was the only cleanup.

A database restore on self-hosted Claude Managed Agents undoes more than pauses. Forced stops, archives, and deletes that came after the backup are undone as well. Once the agents are paused again, and while sandboxes are still off, he works through the remainder:

* Repeat each forced stop.
* Redo other later changes, such as revoking keys.
* Archive each session that ended after the backup.
* Delete again each session that he had deleted.

This applies whether or not he was able to read the list of paused agents before the restore.